At journal club, a graduate student in ecology keeps hearing the word "agent" and can't tell how it differs from the chat window she already uses. The Claude Academy course AI Fluency for Scientists (beta) gives a short definition in lesson 29, "Learn what an agent is," which takes 7 minutes. An agent is an AI that works toward a goal on its own. It takes a step, checks what came back, decides what to do next, and repeats until the job is done. A chat differs because the person directs every step. The lesson makes the definition concrete with an exercise in Claude: she builds an agent that sends a weekly report on what is new in her field.